**Decision guide: should you take "The AI-native SDLC playbook"?**

This Claude Academy course covers the use of Claude throughout the software development lifecycle (SDLC). The questions below show whether it fits your situation.

*What is your role?* The intended readers are engineering leads, platform leads, and security leads.

*Has your organization adopted Claude Code?* The course is meant for organizations that already use it and whose approval gates, reviews, and handoffs still move at human speed.

*What kind of organization is it?* The playbook was written for large enterprises, and for regulated ones above all. In those settings the review queue cannot be allowed to build up, and code cannot ship under-reviewed.

*How much can you change?* The plays, which are the playbook's individual practices, assume authority over how the organization plans, reviews, tests, and deploys. Control over how code gets written is not enough on its own.

*Do you have the working setup?* Running the plays calls for comfort with Claude Code in daily work, together with a Git repository and a CI pipeline that you are allowed to change. Look under "Getting started" in each play for its own prerequisites. Several plays list none.

*What do you expect in return for your time?* Plan on 1.5 hours for 14 lessons. No completion badge is offered, so someone who needs a badge will not get one here. If you would rather read everything in one place, the Claude blog carries the complete playbook on a single page.